**Auditing changes to one Claude Code Security scan run**

Archiving an individual scan run, unarchiving it, or resuming it after a billing pause each produces a Compliance API entry for Claude Code Security. The state change shows up as `"archived"`, `"unarchived"` or `"resumed"` in the `action` field, which also permits `"created"`, `"migrated"` and `"unspecified"`. `GET /v1/compliance/activities` returns these entries as `ClaudeCodeSecurityScanRunUpdated` objects, whose type string is `claude_code_security_scan_run_updated`.